**Q: I've got one general MCP tool that handles both GET and POST requests. If its description spells out which calls are safe and which aren't, that should pass Anthropic Directory review, shouldn't it?**

It won't. According to the tool-design reference in the `build-mcp-server` skill of the `mcp-server-dev` plugin, Anthropic Directory review requires read operations and write operations to be in separate tools. A single tool that accepts both GET and POST/PUT/PATCH/DELETE is rejected. The reference addresses your workaround explicitly: documenting safe versus unsafe use within one tool's description does not satisfy the requirement. This is a pass/fail criterion for servers submitted to the Directory, so split the tool into one that reads and one that writes before you submit.